**Why a security posture attestation can name nobody**

An attestation in the Claude Compliance API security posture results sometimes arrives without a person attached. Check the key's scopes first: seeing who attested takes either `read:compliance_user_data` or `read:org_audit` on the Compliance Access Key. With a suitable scope, the person is still missing if their account has been deleted or is in the middle of deletion, or if the endpoint does not report attesters for the organization. Otherwise the response gives a user ID prefixed `user_` in `user_id`, beside the fixed `type` value `user_actor`. The object that holds both, or is `null`, is `attested_by`.